`meeting.rtms_started`, `webinar.rtms_started` and `session.rtms_started` are the lifecycle start events for Zoom RTMS, the backend-first media ingestion covered by the RTMS 5-Minute Preflight Runbook in the partner-built Zoom plugin of anthropics/knowledge-work-plugins. The runbook says processing starts only after one of these events arrives, and that stop events should deactivate the pipeline. It gives one diagnostic for this check: if media handling begins before the lifecycle start, session gating is wrong.